Leaving a field out and sending it empty mean different things when one Claude Managed Agents session overrides its agent. An absent field keeps what the referenced agent version defines, whereas `null` (or `[]` for a list) removes it for that session. A third option, supplying a value, swaps the agent's value out completely. Removal always applies to `system` and `skills`, but `model`, `tools` and `mcp_servers` carry exceptions that answer with status 400. These are the tri-state rules of `agent_with_overrides`.